A language-tutoring app deletes each lesson's session the moment a student signs off. The next day, the tutor's notes about the final few exercises are gone.

The notes live in a memory store in self-hosted Claude Managed Agents. Changes that the session's sandbox hadn't saved at deletion can't be recovered, so the app must give the sandbox time to save. Whenever it deletes a session that uses a memory store, it should point its client at the self-hosted server and follow this order:

1. Wait until the session's status isn't `running`. Otherwise the server can refuse to archive it.
2. Copy any needed files from `/workspace`, because archiving removes the volume.
3. Archive the session.
4. Wait 2 minutes.
5. Delete the session.

This protects future lessons. The notes already lost stay lost.